**Questions and answers: cloud sessions and self-hosted runners in Claude Code 2.1.318**

*Does a Claude Code cloud session need a repository?*
Not always. The 2.1.318 changelog lists a No repository option, which lets a cloud session start without picking one. The option is described for sessions on an Anthropic-hosted environment.

*Can tools other than Playwright use the browser in a cloud session?*
Yes. Cloud sessions come with a built-in Chromium, and the 2.1.318 changelog added the usual Chrome names for it. Other tools can now find it through `google-chrome` and `CHROME_PATH`.

*Does the `deniedMcpServers` list stop connectors in these sessions?*
Its URL entries do under one condition. As of 2.1.318 they block connectors in cloud sessions and on self-hosted runners where the session is given the connector's own URL. A connector that falls outside that case has to be denied by name. The same change made URL entries block Anthropic-provided servers whose upstream URL matches the entry.

*How can a self-hosted runner's hook tell why it was called?*
The orchestrator's spawn-runner hook can read the environment variable `CLAUDE_RUNNER_SPAWN_REASON`, added in 2.1.318. It gives the reason that Anthropic sent the request, and `runner_lost` and `resumed` are two example values.

*Is that variable always present?*
No. `CLAUDE_RUNNER_SPAWN_REASON` is unset when Anthropic sent no reason, so a hook that reads it has to allow for its absence.